Managing customer support across several communication channels from within Claude is the job of a Claude marketplace plugin that works with Chatway, a customer service helpdesk. Its listing opens with the sentence "Manage omnichannel customer support in Claude with Chatway." The full name under which the plugin appears is "Omnichannel Customer Support - Chatway".